Two libraries sit unconnected in a plant-care reminder app: one can obtain the workload's identity from a local agent, and the other calls Claude. The developer needs the glue between them in Python.

The glue is a token provider for Workload Identity Federation with Idira Secure Workload Access (SWA). The third-party `spiffe` package (`pip install spiffe`) supplies `JwtSource`, which connects to the SWA Agent socket at `SPIFFE_ENDPOINT_SOCKET`. A small function returns the JWT-SVID, a short-lived identity token, and the Anthropic Python SDK receives that function through `WorkloadIdentityCredentials`:

```python
import os
import anthropic
from anthropic import WorkloadIdentityCredentials
from spiffe import JwtSource

AUDIENCE = "https://api.anthropic.com"
jwt_source = JwtSource()


def fetch_jwt_svid() -> str:
    return jwt_source.fetch_svid(audience={AUDIENCE}).token


client = anthropic.Anthropic(
    credentials=WorkloadIdentityCredentials(
        identity_token_provider=fetch_jwt_svid,
        federation_rule_id=os.environ["ANTHROPIC_FEDERATION_RULE_ID"],
        organization_id=os.environ["ANTHROPIC_ORGANIZATION_ID"],
        service_account_id=os.environ["ANTHROPIC_SERVICE_ACCOUNT_ID"],
        workspace_id=os.environ.get("ANTHROPIC_WORKSPACE_ID"),
    ),
)
```

The federation rule must match this workload's own SPIFFE ID.